**Finding out what happened to a cloud task's last run**

Failed, didn't run, needs input: these are three outcomes that the list of scheduled tasks can report for a cloud task's most recent run. For a failure, History can give the reason. Anthropic made this improvement to scheduled task status in Claude Code on the web as part of release 2.1.334.